# How to Add Prompt Caching to Existing Claude API Code

Prompt caching lets Claude API requests reuse an identical prompt prefix, up to a breakpoint set with `cache_control`. When an application already builds its prompts, work through these five steps in order.

**1. Trace the assembly path.** Locate the code that constructs `system`, `tools` and `messages`, and list every input that feeds any of them.

**2. Classify each input by stability.** The class decides where the input goes:

| How often it changes | Where it belongs |
|---|---|
| Never | Early in the prompt, ahead of any breakpoint |
| Per session | After the global prefix, cached per session |
| Per turn | At the end, past the last breakpoint |
| Per request (timestamps, UUIDs, random IDs) | Removed, or moved to the very end |

**3. Compare rendered order with stability order.** Stable content has to come physically before volatile content. A timestamp written into the header of the system prompt fails this check, and it leaves everything behind it uncacheable whatever markers are present.

**4. Place breakpoints at stability boundaries.** A boundary is the point where stable content ends and more changeable content begins.

**5. Audit for silent invalidators.** These are inputs that alter the prefix bytes from one request to the next without drawing attention.

Markers appear only at step 4, after ordering has been settled. Ordering carries more weight than markers do: a correctly ordered prompt gets most of its caching for free, while a badly ordered prompt cannot be rescued by adding `cache_control` to more blocks.